Skills in Claude Managed Agents depend on the `read` tool, so a session can't have skills while its tool list has been emptied. This matters when creating a session with per-session overrides: if the agent's skills are inherited, or the override supplies some, wiping the tools is rejected with status 400. The failing case is `tools` set to `null` or `[]` in an `agent_with_overrides` object while the effective `skills` list still has entries.